**Q: Our security tooling uses long-lived API keys. Can we keep them in our CVP workspace in Claude Console?**

No tier of Anthropic's Cyber Verification Program (CVP) allows long-lived API keys in a Claude Console workspace. The rule depends on your tier and the date:

- **Defense Access, until February 28, 2027:** only API keys that expire within seven days are allowed.
- **Defense Access, after February 28, 2027:** API keys aren't allowed at all.
- **Red Team Access and Specialized Access:** API keys must be turned off.

A workspace stays inactive for CVP until it meets the requirements. If you're on Defense Access, treat short-lived keys as temporary and plan to stop using API keys in that workspace by the cutoff.